**Installing Claude Code through a Linux package manager**

A user on Alpine, Debian, Fedora or RHEL may prefer a package manager to the native install script. Claude Code supports that choice on those distributions, even though the native install remains the recommended route on Linux. The package managers that can install it there are apt, dnf and apk.